**Can an employer see prompts sent through Claude Code behind a gateway?**

Prompts, responses, commands, and file paths can reach an organization when it turns on logs and traces for one of its telemetry destinations. Without that opt-in, the collector gets usage data: who the developer is, how many tokens were used, and which model ran. This is how the Claude apps gateway behaves, the self-hosted server that developers sign in to with corporate SSO. Prompt and completion content passes through it without being logged or stored there, so the per-destination telemetry setting is what decides whether the collector receives such content.